**Troubleshooting: finding the organization setting behind a member's question**

When a member asks about one of the features below, an administrator can check whether the relevant organization setting changed. The Claude Compliance API lists such changes at `GET /v1/compliance/activities`, inside the `updates` array of `ClaudeOrganizationSettingsUpdated` activities. Each entry's `type` names the setting.

*A member asks why Claude Science can act without approval for each step.* In auto mode in the standalone Claude Science desktop app, Claude approves its own actions instead of asking the member to approve each one. An organization setting lets members use auto mode. Search for `claude_science_auto_mode_enabled` to see when it changed.

*A member asks about bringing cookies over from another browser.* One organization setting lets members import cookies and site data from other browsers into the built-in browser of the Claude desktop app. Its changes carry the type `built_in_browser_data_import_enabled`.

*A member can open a Claude Security project that nobody shared with them.* This matches the "View all projects" setting, which controls whether members may open every project in their workspace, including archived projects and projects not shared with them. Check `claude_security_view_all_projects_enabled`.

*A member expects "Triage all projects" to cover an archived Claude Security project.* It does not. That setting controls whether members who have "View all projects" may also triage findings in every project in their workspace, with archived projects as the exception. Its history is under `claude_security_triage_all_projects_enabled`. Because the triage setting applies to members who have "View all projects", read both entry types together when investigating triage access.